**`query_too_large`, `query_timeout`, 414, and 404 in the Claude for Government Analytics API**

`query_too_large` is a 400 error from the Claude for Government Analytics API (beta), and its fix is a shorter range. `query_timeout` arrives with status 504 and calls for a shorter range or grouping by fewer fields. A 414 carries the message `Request URL is over 8 KiB or has more than 256 query parameters`, which means sending fewer values, spread across several requests. A 404 with `no such Analytics API endpoint` means the path must end in `/usage` or `/cost`.